# Four Beliefs About "Idle" That Workflow Runs Overturn

In Claude Managed Agents (beta, header `managed-agents-2026-04-01`), an agent can write a *workflow*, a program that runs many agents and combines what they return. One execution of it is a *workflow run*, and its agents work in session threads. The following assumptions fail once runs are involved.

**"If no thread is busy, the session goes idle."** Expect the status to stay `running` for as long as a run is running, including stretches when none of its threads is doing anything. An `idle` with `requires_action` appears when two things coincide: no thread is working, and a thread is waiting on your client.

**"An idle session has no open runs."** A paused run does not hold the session in `running`. When the budget is reached, for instance, the session idles with `budget_reached` while the run is still open. That work is unfinished until the run ends.

**"When the run ends, the job ends."** After reading a run's result, the agent can launch another run. Look for open runs again before you draw a conclusion.

**"Any `end_turn` means success."** Completion needs two conditions together. First, each run that you saw announced with `workflow_run.created` has sent `workflow_run.status_ended`. Second, a `session.status_idle` arrives after that with `stop_reason` `end_turn`, and no request of yours, such as an interrupt, caused it. If you did interrupt, ignore idles until you send your next `user.message` or `user.define_outcome`, and count only one that follows it.